**The `aws-external-anthropic` host for Managed Agents sessions**

`https://aws-external-anthropic.$AWS_REGION.api.aws/v1/sessions` is the URL that receives a POST request when a Claude Managed Agents session is created on Claude Platform on AWS. The AWS region is written into the hostname, between `aws-external-anthropic` and `api.aws`, and the path `/v1/sessions` matches the one used on `api.anthropic.com`. The curl example for this beta endpoint carries the header `anthropic-beta: managed-agents-2026-04-01` and is signed with AWS SigV4.

```bash
curl https://aws-external-anthropic.$AWS_REGION.api.aws/v1/sessions
```